On her first day at a veterinary-clinic scheduling startup, a TypeScript developer clones the repository and finds no secret to paste into her settings. The app uses Claude Models on Google Cloud (Anthropic managed), the Anthropic-operated Claude API reached through a Google Cloud project.

The beta `AnthropicGoogleCloud` client from `@anthropic-ai/google-cloud-sdk` gets a Google access token from Application Default Credentials. For local development, she signs in once:

```
gcloud auth application-default login
```

When the app runs on Google Cloud, the token comes from the attached service account. Where a key file is used, `GOOGLE_APPLICATION_CREDENTIALS` points to it. Google's Workload Identity Federation and service account impersonation also work through Application Default Credentials. Whichever identity makes the calls needs `roles/claude.user` on the project, so an administrator grants that role to her and to the production service account.